**Briefing for Deal Desk workshop participants**

**What it is.** Deal Desk comes from the Code with Claude workshops run by Anthropic, whose materials are published in the GitHub repository `anthropics/cwc-workshops`. Found under `production-ready-agent/`, it is a chat-first UI for a multi-agent M&A research team on the Claude Managed Agents API.

**Its status.** This is sample code. It is unmaintained and closed to contributions, and the companies and financials it uses are all fictitious.

**What to bring.** Four things are required: an Anthropic API key that has the Managed Agents beta enabled, bun, `jq` and the `ant` CLI. Mac users can install the last one as follows:

```bash
brew install anthropics/tap/ant
```

**What is supplied.** Shared assets sit in `seed/`. The agents and sub-agents are defined in `seed/agents/*.yaml`, and the sandbox is configured in `seed/environments/research.yaml`. The folder also contains memory entries, CSV files for fictional targets and the outcome rubric. The scripts in `bin/` handle provisioning: they are idempotent, call the Managed Agents API once, and write the IDs they obtain into `.env`.

**One method to know.** Three kinds of user input reach a session through `sessions.events.send`, each with its own event type:

- `user.message` carries a chat message.
- `user.define_outcome` defines an outcome.
- `user.tool_confirmation` confirms a gated tool call, which is a call awaiting the user's confirmation.

The first two are implemented in `app/api/steer/[id]/route.ts`, and the third in `app/api/confirm/[id]/route.ts`.